**What to do when a current Claude model stops before finishing**

Output from Claude Sonnet 5.5 can still be cut off before it is complete, and the same holds for Claude Opus 5.5, Claude Fable 5.1 and Claude Haiku 5.5. Ending the next Claude API request with an assistant message (a prefill) is no help, because these four models return a 400 for it. The follow-up request should end with the user speaking instead. An instruction such as "Continue exactly where you left off.", sent as a new user turn, is the continuation method for current models.